**I'm copying the Scribe batch request from the Zoom plugin for Claude and want to see the transcription settings before I run it. What does it set?**

The transcription settings are in the `config` object of the request body. In the batch submit example of the partner-built Zoom plugin (anthropics/knowledge-work-plugins), that object has three entries:

```json
"config": {
  "language": "en-US",
  "word_time_offsets": true,
  "channel_separation": true
}
```

So the example sets `language` to the string `"en-US"` and turns on both `word_time_offsets` and `channel_separation` with the boolean `true`. These are the values chosen for this particular Zoom Scribe example request. The `config` object is one of four in the body, next to `input`, `output` and `notifications`.